**A tour of the `managed-agents/knowledge-wiki` folder**

This folder of the anthropics/claude-quickstarts GitHub repository holds "Knowledge wiki with a dynamic workflow", a tutorial for developers whose agents field repeated questions about documents that change slowly. It reads the corpus a single time into a knowledge wiki, plain markdown in a Claude Managed Agents memory store, and answers from that wiki. Three parts of the folder deserve a first look.

**The notebook.** `distill_documents_into_knowledge_wiki.ipynb` runs top to bottom. Because every cell includes the real output from the recorded run, it also works as a case study to read without executing anything. It compares what ran with the platform's records, measures the cost of a question with and without the wiki, and refers readers to the dreaming cookbook for keeping the wiki current from their agents' transcripts.

**The prompts.** `prompts/` contains four files:

| File | Purpose |
| --- | --- |
| `analyzer_system.md`, `organizer_system.md` | The consolidation method; each ends in an instructions block the notebook fills when it creates the agents |
| `lead_system.md` | The lead agent's prompt, with the run's standing rules and the report's shape |
| `baseline_system.md` | The baseline analyst's prompt |

**The manifests.** Five document manifests, tiered by size, are already in the folder. The default tier is `manifest_core.json`, a fixed list. `build_manifest.py` queries SEC EDGAR as an optional refresh and rewrites the quickstart, mini, standard and full manifests while leaving core untouched. It belongs before the fetch step, not after it.